**Where the schema goes and where the result comes out**

To get entities and relations from a document as a typed object, the Pydantic schema is passed as `output_format` and the object is collected from `parsed_output`. With the Anthropic Python SDK, a 4096-token limit and `claude-haiku-5-5` stored in `EXTRACTION_MODEL`, the request looks like this, where `EXTRACTION_PROMPT` is the prompt template and `ExtractedGraph` the schema:

```python
response = client.messages.parse(
    model=EXTRACTION_MODEL,
    max_tokens=4096,
    messages=[{"role": "user", "content": EXTRACTION_PROMPT.format(text=text)}],
    output_format=ExtractedGraph,
)
graph = response.parsed_output
```

The Claude Cookbook knowledge graph guide makes this call once per document.